A nested `.claude/skills/` directory in Claude Code is one that sits in a subdirectory, such as `apps/web/`. When a skill there has a directory name that clashes with another skill, Claude Code builds its command from two parts: the subdirectory path relative to the working directory, then the skill directory name, joined by a colon. With another `deploy` skill present, `apps/web/.claude/skills/deploy/SKILL.md` is invoked as `/apps/web:deploy`. The path prefix applies to the case of a name clash.